**Q: Can I swap out what `/code-review` does entirely but keep the same command? My team types it by habit and I don't want to teach them a new name.**

Yes. Write your own skill and name it `code-review`. In Claude Code, a project skill or a personal skill with that name replaces the built-in `/code-review` command. Claude Code has rules for resolving skills that share a name, which are worth checking when you set this up.

Replacement is the route because the original can't be edited: it's a bundled skill whose instructions are built into Claude Code, with no `SKILL.md` file on disk. If all you need is for reviews to follow your project's rules, adding them to a `REVIEW.md` file does that without replacing the command.